A flight-comparison agent opens each airline in its own tab. The developer answers every such request with a friendly sentence like "Opened a tab", and the Claude API rejects the conversation.

Tab-management results in the browser use tool (`browser_toolset_20260801`) have a fixed shape. For a successful `new_tab`, `switch_tab`, `close_tab` or `list_tabs` call, `content` must be exactly one `browser_state` block, the structured report of open tabs, because the API renders the result from it. A `new_tab` result also needs exactly one `tab_opened` entry matching the active tab. Other shapes cause an `invalid_request_error`, so the sentence has to go:

```json
{
  "type": "tool_result",
  "tool_use_id": "toolu_01EgTXj1FjE2FCTt2zNFWLao",
  "toolset_name": "browser",
  "content": [
    {
      "type": "browser_state",
      "tabs": [
        { "tab_id": "tab-1", "title": "Documentation", "url": "https://example.com/docs" },
        { "tab_id": "tab-2", "title": "Pricing", "url": "https://example.com/pricing", "active": true }
      ],
      "state_changes": [{ "type": "tab_opened", "tab_id": "tab-2" }]
    }
  ]
}
```